**What to return when a user picks a template**

Rafael has written the code that merges a user's cities and dates into a paragraph of planning instructions. His handler currently returns that paragraph as a bare string, and he needs to know the proper shape of the reply.

In Model Context Protocol (MCP) version 2026-07-28, a server answers `prompts/get` with messages, which the AI application adds to the conversation. The `result` looks like this, with the text shortened:

```json
{
  "resultType": "complete",
  "description": "Guide through vacation planning process",
  "messages": [
    {
      "role": "user",
      "content": {
        "type": "text",
        "text": "Plan a vacation from New York to Barcelona for 2 travelers."
      }
    }
  ],
  "_meta": {
    "io.modelcontextprotocol/serverInfo": {
      "name": "travel-server",
      "version": "1.0.0"
    }
  }
}
```

Rafael's paragraph goes in `text`, inside a `content` object of type `text`, within an entry of the `messages` array. Every MCP result has a `resultType`, and here `_meta` identifies the server by `name` and `version`.